Handing over a hiking-trail recommendation bot, the departing developer leaves a sticky note with two numbers and no explanation. His successor wants to confirm how fast the bot may call the Claude API and how much it may cost per month, without trusting the note.

The Claude Console has a page for each question. **Rate limits**, at `platform.claude.com/spending/rate-limits`, shows the organization's usage tier (the level that defines its limits) and its current limits. **Spend limits**, at `platform.claude.com/spending/spend-limits`, shows the monthly spend cap and lets the organization set a spend limit of its own.

One caution applies to the first page. On Claude Platform on AWS and Claude Models on Google Cloud (Anthropic managed), it displays **Custom tier** for every organization regardless of its usage tier, and the tier spend caps still apply on those platforms.